**Forum thread: two clouds, two Claude models, one effort value?**

**devnora wrote:** We call claude-sonnet-4-6 through Microsoft Foundry and plan to add claude-haiku-5-5 on Amazon Bedrock. Can we compare effort levels on both, or just copy the value across?

**Accepted answer:** Compare them, and do not copy. Effort sets how many tokens Claude spends on a response, and every model is calibrated differently. Adopting a model is one of the two times to run a sweep, meaning the same prompt at each level. Tuning a route is the other.

Both of your platforms are covered. Comparing effort levels is stable on Microsoft Foundry, Amazon Bedrock, Amazon Bedrock (bedrock-runtime), Claude Platform on AWS, the Claude API, Claude Models on Google Cloud (Google managed) and Claude Models on Google Cloud (Anthropic managed). It is also eligible for ZDR (zero data retention), with restrictions that apply to Covered Models.

Both models are among the 19 supported ones:

- Opus: claude-opus-4-5-20251101, claude-opus-4-6, claude-opus-4-7, claude-opus-4-8, claude-opus-5, claude-opus-5-5, claude-opus-5-6
- Sonnet: claude-sonnet-4-6, claude-sonnet-5, claude-sonnet-5-5, claude-sonnet-5-6
- Haiku: claude-haiku-5-5
- Fable: claude-fable-5, claude-fable-5-1, claude-fable-5-2
- Mythos: claude-mythos-preview, claude-mythos-5, claude-mythos-5-1, claude-mythos-5-2

**devnora replied:** So I can test `low`, `medium`, `high`, `xhigh` and `max` on each?

**Accepted answerer:** A place on that list does not guarantee all five. Levels differ by model. The Effort page in the Claude Platform documentation lists the models that support `max` and `xhigh`, so check each of your two models there and remove whatever it lacks.